**Q: Where does the Dx Xaf plugin handle UI logic and user interaction?**

UI logic and user interaction are the subject of devexpress-xaf-controllers, one of the skills in Dx Xaf, the Claude marketplace plugin for DevExpress XAF (eXpressApp Framework). The skill covers XAF Controllers and Actions, which are used to implement that logic and interaction. Three controller types appear in its description: `ViewController`, `ObjectViewController<ViewType,ObjectType>`, and `WindowController`. Lifecycle stages are covered too, including Activated and Deactivated. Dynamic styling of UI elements, such as font color or visibility, is covered by another skill in the plugin, devexpress-xaf-appearance.